`hooks_applied`, a field of `SDKControlInitializeResponse` in the TypeScript Agent SDK (v0.3.238 or later), takes one of two values when the `initialize` request carried `hooks`:

* `true` means Claude Code registered the hooks. A session's first initialize returns it, and so does a repeated initialize sent over the CLI's stdin, where the new hooks replace the ones registered earlier.
* `false` means Claude Code ignored the hooks. A repeated initialize sent to a remote session returns it, which stops a second client that joins from replacing the first client's hooks.